A car dealership's chat widget stores a single text value for its Claude model. That value goes into API requests and also appears on the sales manager's dashboard. The manager wants it to read like a product name, and the developer suspects that prettifying it would break the requests.

The suspicion is right, because an incorrect model ID causes an API error. The Claude Models API keeps the two purposes apart in every model record. `id` is the exact identifier used in requests, and `display_name` is the human-readable name. In the Python SDK:

```python
m = client.models.retrieve("claude-opus-4-8")
m.id             # "claude-opus-4-8"
m.display_name   # "Claude Opus 4.8"
```

The widget keeps `claude-opus-4-8` in its configuration for requests, and the dashboard shows "Claude Opus 4.8" taken from `display_name`. Neither string has to be derived from the other.